**If you know how the Files API is scoped, you know this too**

Developers familiar with the Files API already know the scope that applies to Claude's sandbox: it is the workspace of the request. A team that makes Claude API requests from more than one workspace should keep this in mind when storing container IDs for reuse, because each container is scoped to a request's workspace. This property of the code execution tool's containers is called workspace scoping.